`sharepoint_delete_item` is the write tool in Claude's Microsoft 365 connector that deletes a file or folder. It moves the item, including its contents, to the recycle bin and doesn't delete it permanently. For work or school accounts the tool requires `Files.ReadWrite.All`, is exposed when the organization enables write tools, and also works in OneDrive wherever the user already has edit access.